**Q: I'm reviewing permissions on the GL Reconciler managed agent. What tools and connections does the orchestrator get, and does it see outside documents?**

The orchestrator does not touch untrusted documents. In the GL Reconciler managed-agent template from Anthropic's anthropics/financial-services repository, the counterparty and custodian statements go to a separate tier, the `reader`. The orchestrator has four tools: `Read`, `Grep`, `Glob` and `Agent`. Its connectors are the general ledger MCP and the subledger MCP, both of which are read-only. Among the three tiers in the template's security table, it is the only one with connectors, since the `reader` and the `resolver` have none. Its tool list includes neither `Write` nor `Edit`.